**Enrollment URL endpoint: what goes in the path?**

One value, `user_profile_id`. In the beta User Profiles API, the Create Enrollment URL endpoint has this shape:

```
POST /v1/user_profiles/{user_profile_id}/enrollment_url
```

`user_profile_id` is a string holding the ID of the user profile that you want the enrollment URL for, and such IDs look like `uprof_...`. It is the endpoint's only path parameter, and it determines whose link you get: the returned URL sends that profile's end customer to the Verification Portal.

Keep the platform in mind before you call it. An enrollment URL is the link to create from Claude Platform on AWS, whereas on the Claude API you create an action URL instead.